**Reference card: getting data out of a Claude API response with the Anthropic Python SDK**

| Goal | Expression | Starting point |
|---|---|---|
| Plain Python dictionary | `message.to_dict()` | a message object |
| JSON serialization of the Pydantic model | `message.to_json()` | a message object |
| Request ID | `message._request_id` | an ordinary response |
| Request ID | `raw.headers.get("request-id")` | a raw response |
| Raw headers | `raw.headers` | a raw response |
| The `Message` object | `raw.parse()` | a raw response |

In the table, `message` is what `client.messages.create(...)` returns. A raw response, `raw`, comes from inserting `.with_raw_response` before `.create`:

```python
import anthropic

client = anthropic.Anthropic()

raw = client.messages.with_raw_response.create(
    model="claude-opus-5-6",
    max_tokens=1024,
    messages=[{"role": "user", "content": "Hello"}],
)
request_id = raw.headers.get("request-id")

message = raw.parse()
as_dict = message.to_dict()
as_json = message.to_json()
```

**Choosing a conversion.** Reach for `to_dict()` when Python code will go on working with the message as a plain dict. Pick `to_json()` when the message has to be serialized as JSON.

**Choosing a call style.** The raw form is intended for code that needs the raw headers or other response metadata. Nothing is given up by using it, since `parse()` yields the same `Message` that `messages.create()` would have returned, and both conversions can then be applied to it.

**Finding the request ID.** Two paths lead there, one for each call style. Code that wants only the ID can keep its normal `messages.create()` call and read `_request_id`, while code already holding a raw response can take the `request-id` header directly.